**Tokens that outlast a disconnected Claude Tag gateway**

For up to 10 minutes after a Claude Tag gateway is disconnected, a token issued beforehand can still be valid, because it lasts until its expiry. Claude itself quits calling the gateway, your service in front of internal systems, right away. To disconnect one, find its row in the **Gateways** table, click **Remove**, and confirm the action with **Remove gateway**.